**I grepped `request completed` from the proxy of our Claude Enterprise MCP tunnel and got several lines. Which one is mine, and how do I read it?**

Look in the `mcp-proxy` output for the line whose `request_host` field contains your connector's hostname. Its `status` field is the response from your MCP server. A `200` or `202` logged at the time you made the tool call tells you that the tunnel works. A `401` that appears before sign-in is normal and needs no fix. Two outcomes call for troubleshooting: no line exists for the call, or the call shows some other status. In either case, the next job is to find where the request failed. With several installs, check each one's log, since any of them can receive a request.